How many credential slots should the config file have? A developer at a mobile carrier is wiring up a small triage screen for the company's Claude-based support assistant. It shows a list of safety cases, and clicking one should open the message that was flagged.

Two slots are needed, because the Compliance API authenticates those steps differently. The Safety Case endpoints accept keys, namely some Compliance Access Keys and Console Admin API keys. Not every Compliance Access Key qualifies, so the developer should confirm that the chosen key has access to the Safety Cases API before building on it.

Reading a flagged message works another way: it requires an access token instead of a key, so the key behind the list will not open the message. Organizations on Claude Platform on AWS or Claude Models on Google Cloud (Anthropic managed) call the Safety Cases API with their platform's credentials and base URL.